A head of marketing at a logistics firm has a finished review of her LinkedIn ads and a team meeting on Monday. She has plenty of findings but no order of work and nobody assigned to anything. In the LinkedIn Ads Optimizer – Automations.app plugin for Claude, the `linkedin-ads-action-plan` skill handles this step. Its listed job is to translate a LinkedIn Ads audit into "an evidence-ranked read-only action plan with practical tests, owners and expected checks." Each part answers a gap she has: the ranking by evidence gives an order, the tests give something to try, the owners say who is responsible, and the expected checks say what to look at. The plan is read-only, and the plugin makes no account writes, uploads or spend, so carrying it out falls to her team.